Subtitle lines are short, so the developer of a captioning tool on Claude Fable 5.2 tries to stop the model from reasoning. Switching it off gives a 400 error. Setting a small token budget for it gives another.

Both errors are expected in the Claude Messages API. Claude Fable 5.2 rejects `thinking` type `"disabled"` and type `"enabled"` (extended thinking with a budget). The same holds for Mythos 5.2, Opus 5.6, Sonnet 5.6, Opus 5.5, Sonnet 5.5, Fable 5.1, Mythos 5.1, Fable 5, and Mythos 5. All ten accept `"adaptive"`, where Claude determines whether and how much to think, and use it when the field is absent.

To cut cost or latency, the tool can lower effort, which scales down the whole response, thinking included:

```json
{
  "thinking": {"type": "adaptive"},
  "output_config": {"effort": "low"}
}
```